# How to read a Google Cloud project's data controls with the Claude API

The Claude API has a beta endpoint, Get Google-Managed Project Data Controls, that reports which encryption keys and storage buckets a Google Cloud project has set for Claude on Google Cloud's Agent Platform, and what state each region is in. These steps cover one read.

**1. Confirm ownership.** The organization making the call must already have proved that it owns the Google Cloud project.

**2. Find the project's number.** The path takes `project_number`, a value such as `123456789012`. Google Cloud projects also have a project ID, and that is not what belongs in the path.

**3. Add the beta header.** Because the endpoint is in beta, every request must carry `google-managed-data-controls-2026-09-01` in `anthropic-beta`. The `anthropic-version` header is optional.

**4. Send the GET request.** The request line and the required beta header look like this, with authentication left out:

```http
GET /v1/organizations/providers/google/projects/123456789012/data_controls
anthropic-beta: google-managed-data-controls-2026-09-01
```

**5. Read the result.** The response is a `BetaGoogleManagedProjectDataControls` object with four top-level fields:

- `type`, which is always `google_managed_project_data_controls`
- `project_number`, the decimal number of the project the controls belong to
- `cmek`, the customer-managed encryption key control
- `storage`, the customer-owned storage control

There is no step for creating the object first. An organization has exactly one for each Google Cloud project whose ownership it has proved, and while the object can be read and updated, it cannot be created or deleted.